**Weird one: my Claude Agent SDK agent starts each session knowing things that were noted in earlier ones, even though I passed an empty settings list. What is feeding it that, and can I stop it?**

The likely cause is auto memory, a set of saved memories stored at `~/.claude/projects/<project>/memory/`. The Claude Agent SDK loads it into the system prompt at session start, and it does so regardless of `settingSources` (`setting_sources` in Python), so an empty array leaves it in place. There are two ways to disable it: set `autoMemoryEnabled: false` in settings, or set `CLAUDE_CODE_DISABLE_AUTO_MEMORY=1` in `env`.